**Q: The tunnel is up, but nobody on my team sees our internal MCP servers in Claude. Shouldn't they show up automatically?**

They don't appear until they are registered. With MCP Tunnels (private beta), an organization admin first opens claude.ai, goes to Organization Settings → Connectors → Add → Custom → Web, and enters each MCP server by its tunnel hostname. The subdomain prefix of that hostname matches the route key in the MCP Gateway config, so a route named `docs` on the tunnel domain `abcd1234.tunnel.anthropic.com` is entered as `docs.abcd1234.tunnel.anthropic.com`.

After that, each person goes to Settings → Connectors and clicks Connect for every MCP server they want to use.